Local business search is a Zapia capability that lets users ask for nearby businesses or services. Zapia is the AI assistant that BrainLogic built with Claude for consumers in Latin America. According to Anthropic's case study, Claude answers these requests using BrainLogic's database of millions of Latin American business WhatsApp numbers, which allows it to connect the user directly with the business or service.